**Q: In a Zoom Meeting SDK Electron app, event handlers get registered at initialization, before authenticating or joining. Correct?**

Correct. The Meeting SDK Electron runbook in the partner-built Zoom plugin, found in Anthropic's knowledge-work-plugins repository, puts handler registration in the first step of the lifecycle. The full order it asks you to confirm is this:

1. Initialize the SDK and register event handlers.
2. Authenticate the SDK session/token.
3. Join or start the meeting or webinar with role-appropriate credentials.
4. Handle in-meeting events and network/media state updates.

Authentication therefore sits between initialization and the join or start call, and the credentials in step three have to suit the role of the person entering the meeting.